**Unattended runs: the three properties of the morning plant pulse**

Morning-plant-pulse, a skill in the Claude for Manufacturing plugin, builds a plant's morning production report overnight. It defines "safe to run unattended" as three properties and treats each one as a real constraint.

*It asks nobody anything.* No one is present at 4am to answer. An attended run might ask which date range to use. The unattended run takes the production-day range from the `## Plant context` block and says which range it used. When no Plant context exists, it picks the latest complete production day in the exports, notes this in the freshness banner, and lists "no plant profile" among the gaps. Today's date is never chosen, because it has no data. The publish step is equally question-free: if two artifacts carry the exact dashboard title, the run uses the one at the stored URL, or else the most recently updated, and names both. The skill's reasoning is that a run blocked on a question produces nothing, which is worse than a partial report because the gap surfaces only at the meeting.

*It is idempotent,* meaning that repeating it does not multiply its output. Re-running the same production day overwrites that day's record by key and updates the same dashboard. Someone will re-run it, after a late export or out of mistrust of the first run, and two reports for one day would leave the meeting arguing over which is right.

*It reports gaps rather than failing on them.* When last night's export did not land, the run completes and says so at the top. A failed publish is treated the same way: the run falls back and says so. To a supervisor at 6am, silence, stale data and a crashed run all read as nothing to look at.